**Fallback credit and the resumption token**

Fallback credit, for a Claude API request that enables Resumable Messages (beta header `resumption-2026-10-08`), comes through the resumption token, which replaces the fallback credit token. A refusal whose `stop_details.resumption.type` is `unavailable` provides no such token. Starting that refused turn again on another model without a token gets no fallback credit.